`updated_at` does a second job in responses from `GET /v1/organizations/claude_code/managed_settings/rbac_group_default`, part of the beta Claude Code Managed Settings API for Claude Enterprise organizations: it explains a `null` value in `settings`. The field is `null` only when no default Claude Code managed settings are set. A response with `settings` equal to `null` and a timestamp in `updated_at` therefore means the stored document can no longer be read.